A support-tools developer found a bug that appears only on a follow-up message: her Claude Code plugin handles the first request well and mishandles a later one that cites a style guide. Pasting the earlier conversation into the test prompt doesn't reproduce a real follow-up.

`claude plugin eval` (Claude Code v2.1.269 or later) has two fields for this, both available only in `case.yaml`. `context.history_file` names a `.jsonl` transcript in the case directory to resume, and the case's prompt becomes the next user turn. `context.add_dirs` lists directories inside the case directory that Claude may read during the run.

```yaml
schema_version: "1.1"
name: follow-up-reply
context:
  history_file: earlier-chat.jsonl
  add_dirs: [style-guide]
```

Access through `add_dirs` is read-only, so Claude can consult the style guide but can't change it.